Students type any topic into a chemistry flashcard app, and Claude Sonnet 5.5 returns cards as JSON. Trusting the schema completely, the developer feeds every reply straight to the parser. A rare request that Claude declined broke the card view.

Structured outputs (`output_config.format` on the Claude API) make a response that finishes normally valid and parseable. A safety refusal is an exception. If Claude refuses for safety reasons, the response has `stop_reason: "refusal"`, and its output may not match the schema.

The app now branches on the stop reason in Python before it touches the JSON:

```python
if response.stop_reason == "refusal":
    show_notice("No cards for this topic.")
elif response.stop_reason == "end_turn":
    render_cards(response)
```

At `end_turn`, `render_cards`, the app's own function, reads the JSON from the last `text` block.